Three kinds of item have to be identified when a company's cash account is compared with its bank statement: checks that were issued but have not cleared (outstanding checks), deposits booked in the general ledger (GL) that the bank has yet to credit (deposits in transit), and bank charges, interest or adjustments that the GL does not yet record. With both balances obtained for the same period end, these items bring each side to an adjusted balance. The `reconciliation` skill in Anthropic's finance plugin, in anthropics/knowledge-work-plugins, sets this out as its bank reconciliation process.